**We archived a few old service accounts, and while tidying up I'd like to drop their workspace roles down to plain user as well. Can I still edit them?**

No. Once a service account is archived, the Claude API's beta Update Service Account Workspace Member endpoint will not update it, and the request is rejected. That holds for any role you try to set, so sending `{"workspace_role": "workspace_user"}` to `POST /v1/organizations/workspaces/{workspace_id}/service_accounts/{service_account_id}` fails for an archived account just as a promotion to `"workspace_admin"` would. A cleanup script should leave archived service accounts out of its role updates. Archived workspaces are a separate restriction on the same endpoint: calls that target one return HTTP 400.